**Questions and Answers: Claude for Small Business**

*What did Anthropic release?*
The Claude changelog announced that Claude for Small Business was available. It packages connectors, which link Claude to other software, together with workflows that come ready to run. The target is the set of tools small businesses already rely on day to day.

*Where is it turned on?*
In Claude Cowork. A user flips the toggle there, then connects the tools the business uses, and then selects which job Claude should take on.

*What sort of work can it take on?*
Anthropic names closing the month, chasing invoices, and planning payroll as examples of jobs a user can pick.

*Can it send messages or move money without asking?*
No. According to Anthropic, the user gives approval before anything is sent, posted, or paid. The person running the job keeps the final decision on each of those actions.

*Is there training to go with it?*
Yes. AI Fluency for Small Business is a course offered alongside Claude for Small Business. It is free and available on demand.

*What is the short version for a busy owner?*
Turn on Claude for Small Business in Claude Cowork, link your tools, choose a job such as closing the month, review and approve whatever would go out, and take the free AI Fluency for Small Business course whenever it suits you.